**Isolating one kind of Claude in Slack spend**

Spend on Claude Tag (Claude in Slack) is sorted into the categories `engaged`, `proactive`, `scheduled`, `monitoring` and `dm`. A Claude Enterprise organization with a `read:analytics` API key can split the Claude API's legacy Get Cost Over Time report into per-category values with `group_by[]=claude_tag_category`. Restricting the report to selected categories always leaves out uncategorized usage, and the filter that does the restricting is `claude_tag_categories[]`.

```
GET /v1/organizations/analytics/cost_report?starting_at=2026-03-01T00:00:00Z&claude_tag_categories[]=proactive&group_by[]=claude_tag_category
```